**Q: My laptop still has Node 18 from an older project. That should be fine for Anthropic's customer support agent quickstart, right?**

No, Node 18 is below the stated requirement. The Claude Customer Support Agent quickstart in anthropics/claude-quickstarts requires Node.js 20 or later, so upgrade before running `npm install`. The README gives this requirement alongside the install step, where it also notes the library the app depends on: the Anthropic TypeScript SDK, published as `@anthropic-ai/sdk`, at version v1.x. With Node.js 20 or newer in place, you install dependencies, set the environment variables and start the app with `npm run dev`.